**`systemMessage` and `terminalSequence` in Claude Code hook output**

`systemMessage` is the field a Claude Code hook returns to show the user a message. Be aware that some hook events discard it or deliver it elsewhere. `terminalSequence` is a different field for a different job: a hook returns it to trigger a desktop notification, set a window title, or ring the bell. These fields matter because command hooks on macOS and Linux can't send escape sequences directly to the interface.